**Test setup** rejects certain Amazon S3 bucket configurations when you connect customer-owned storage for Enterprise Frontier Safeguards (beta) in the Claude Console. It fails if the bucket's default encryption names the KMS key by an alias name, an alias ARN, or a bare key ID, so use the key ARN. It also fails if one of the CloudFormation template's required lifecycle rules is missing, or if another rule expires objects. For a bucket built with your own tooling, copy the template's lifecycle rules and add no other.